Email Agent is a demo in Anthropic's `anthropics/claude-agent-sdk-demos` repository, found in the `email-agent` directory. Built with the Claude Agent SDK, it is an IMAP email assistant that is still in development. It can display your inbox, perform agentic search to find emails, and provide AI-powered email assistance. Like the other demos in the repository, Email Agent is for local development only and should not be deployed to production or used at scale.